Arjun authenticates Claude Code with an API key and runs it from scripts. He wants his scripted requests to carry a beta header, and he had started sketching a small proxy to inject it.

The proxy isn't needed. The `--betas` flag adds beta headers to the API requests Claude Code makes when run with `-p`, the mode that answers a query and exits:

```bash
claude -p "query" --betas context-1m-2025-08-07
```

Two conditions apply. The flag is used together with `-p`, and it is for API key users only. Arjun qualifies, but a colleague who doesn't use an API key can't rely on the same command.